**Should I return only the `tool_use` block, or everything Claude sent?**

*Claude's response had thinking plus a tool call. My habit from older projects is to construct a fresh assistant message from the pieces I care about. Is that still the way?*

Don't reconstruct it. When a Claude API response contains thinking blocks and a tool call, continue in two steps:

1. Add the entire assistant message to the conversation unchanged, with its `thinking` or `redacted_thinking` blocks and its `tool_use` block as received.
2. Append your `tool_result`, carrying the tool's output, after that message.

Altering the thinking blocks gets the request rejected with a 400 `invalid_request_error` stating that `thinking` or `redacted_thinking` blocks in the latest assistant message cannot be modified. If you already see that error, switching to this pattern fixes it.